**Q: I run Claude Code inside WSL2 and PyCharm on Windows. Typing `/ide` gives me "No available IDEs detected". My coworker is on WSL1 and has no trouble. What's different?**

The difference is networking. The Claude Code CLI in your WSL2 shell has to connect to the JetBrains IDE running on the Windows host. When that message appears on WSL2, the usual cause is WSL2's NAT networking or Windows Firewall blocking the connection between the two. WSL1 uses the host's network directly, so your coworker's setup isn't affected.

There are two fixes. The recommended one is a Windows Firewall rule that allows WSL2 traffic. The other is switching WSL2 to mirrored networking, which requires Windows 11 22H2 or later.